A systems administrator at a retailer delivers Claude Code policy in more than one way and has decided to have all of the sources combined. Most machines receive settings from the server, but a few back-office machines never do. She needs to know where the switch goes.

The switch is `managedSourcesBehavior`, a managed-only key that requires Claude Code v2.1.242 or later. She sets it in the highest-priority source she deploys:

```json
{
  "managedSourcesBehavior": "merge"
}
```

For a machine that doesn't receive server-managed settings, she sets the key in its MDM profile too. Placement matters because Claude Code reads this key from the source it would select under the default `"first-wins"` behavior, or from a higher-ranked source that sets the key. She should turn merging on only where developers can't create or edit an MDM policy or managed settings file.